**I stripped our prompt down to one line for speed and the answers went off target. What did I get wrong?**

*The original explained who our users are and what the output is for. I figured Claude would work that out.*

You probably removed context along with the padding. A low-latency prompt for the Claude API should be concise and still clear. Unnecessary details and redundant information can go, such as an instruction stated twice. What has to stay is anything that conveys your intent, because Claude lacks context on your use case and might not make the inferences you intended when the instructions are unclear. Put back the lines about audience and purpose in compact form, and take your token savings from the repetition.